Developer API keys and App Attest belong to the "anywhere else" group of Claude API authentication methods. That group applies when code is not on the developer's own computer and is also not in CI or on a server with an identity provider. App Attest is the option for an iOS or macOS app, and a Developer API key is another example from the same group. Organization management is handled separately: the Admin API and the Compliance API use Admin API keys and tokens.